**Briefing for sales and business development: what to expect from NDA triage**

Anthropic's claude-for-legal repository includes the Commercial Counsel plugin (`commercial-legal`), and its nda-review skill was built for sales and business development staff to use before pinging legal. It is a reference skill that rates an inbound NDA GREEN, YELLOW or RED, reserving lawyer time for the agreements that need it. Three situations change what a user gets back.

**The playbook for the relevant side is not set up.** The team's config has two playbook sections, `### Sales-side playbook` and `### Purchasing-side playbook`. The skill has Claude read the one matching the company's role and state the side in its output for the reviewer. When that side shows `[Not configured]`, triage cannot proceed until the user runs `/commercial-legal:cold-start-interview --side <side>`.

**The document is more than an NDA.** Before examining NDA-specific provisions, Claude runs a scope check. Any obligation beyond confidentiality makes the rating YELLOW automatically, regardless of how the NDA terms themselves look. The extra provisions are flagged and the document is routed for attorney review. Claude is instructed not to pass a services agreement, a term sheet or a covenant package silently through NDA triage merely because it is labeled "NDA".

**The result is headed to a wider audience.** If a named destination appears to fall outside the privilege circle, meaning that sharing there would waive legal protection, Claude flags the problem. It then offers a privileged version for legal only, a sanitized version for the broader channel, or both. The skill rules out quietly adding a privileged header and helping to post the text where the header gives no protection.